Where should "rename these files" go, and where should "you are a careful reviewer" go? The Claude Managed Agents beta keeps the two apart. The first is a task, and tasks belong in user messages, which describe the work. The second shapes persona and behavior, so it belongs in the agent's configuration, in the system prompt field named `system`.